Before a forecast call or a one-on-one with a manager, a seller can ask Anthropic's knowledge-work-plugins sales plugin for a written account of commit, best case and pipeline, along with what changed and where the risk lies. A plain request is enough:

```
Write my forecast for this quarter
```

The material comes from open opportunities or from an uploaded pipeline export, and the skill that does this work is named `forecast`.